**Deploying self-hosted sandboxes on GKE, EKS or another gVisor cluster**

Clusters on GKE and EKS, along with other Kubernetes clusters running gVisor, can host self-hosted sandboxes for Claude Managed Agents. Support has known gaps, so check the list in the install guide before deploying. Installation goes through a Helm chart whose version matches the `sandboxes-vX.Y.Z` release that published it. The chart is distributed at an OCI address and is named `cma-sandboxes`:

```
oci://us-docker.pkg.dev/anthropic-public-registry/sandboxes/charts/cma-sandboxes
```